The Outtake team, which built the Recon Agent cyber investigator on Claude, concluded that prompts provide flexibility when needed while hardcoding where possible ensures stability. Their advice is to identify what an agent should always do, every time, and make it part of the guardrails in the harness, the environment of memory, tools, skills and guardrails around the agent. "Pull these things out of the prompt and put them into the harness," said engineering lead Jack Hayford, who added that the agent then has more context space and attention for areas where it can really thrive.